**I put `example.com` in my environment's `allowed_hosts`, so subdomains like `docs.example.com` are covered just as they are in a tool's domain list. Correct?**

Not correct, because Claude Managed Agents (beta header `managed-agents-2026-04-01`) matches the two lists by different rules. A domain entry on `web_search` or `web_fetch` includes its subdomains. An entry in `allowed_hosts`, the host list of a cloud environment with `limited` networking, matches a single exact host unless it begins with `*.`.

For the tool entry `docs.example.com`:

| `allowed_hosts` | Is the tool entry within it? |
| --- | --- |
| `["example.com"]` | No |
| `["docs.example.com"]` | Yes |
| `["*.example.com"]` | Yes |

With only `example.com` listed, an enabled tool that has `docs.example.com` in `allowed_domains` makes session creation fail with a 400 error. Name the exact host or use the wildcard form.